Migrating existing ETL (extract, transform, load) processes without recreating them by hand, running data operations autonomously from sampling data through optimizing transformations, and keeping existing pipelines maintained and optimized as requirements change are three tasks that one data integration company handles with Claude. That company is Matillion. Anthropic's case study names these uses alongside Matillion's creation of data pipelines from plain-English descriptions.